A developer of a travel-booking assistant on Claude Opus 5.5 has to tell her manager how badly history trimming damages the model's earlier reasoning. Her first draft counts failing requests, which inflates the damage, since one stale block fails again on every later replay.

The Claude API's preserved thinking check ties each `thinking` block's `signature` to the system prompt, tools and messages before it, so edits to earlier turns invalidate later reasoning. A preserved-thinking migration report starts with its assumptions: scope, traffic classes, platform and model, enforcement status and quality bar. The baseline comes next, with three measurements:

- the share of conversations with a break
- the first-break turn, as median and range
- the replayed-thinking coverage of the test slice

Counting by conversation gives her the number that shows whether a later fix worked.